The Claude Customer Support Agent README uses the Amazon S3 storage service as its example source for an Amazon Bedrock knowledge base. With S3, a bucket has to be created first as the place where files will be uploaded. As an alternative, the files can also be uploaded after the knowledge base has been created. The location chosen for the knowledge base can be S3 buckets, folders or even single documents.